# Troubleshooting: no progress on an Enterprise Frontier Safeguards application made through a vendor

These entries cover companies that applied for Enterprise Frontier Safeguards (EFS, in beta) through a link from a software vendor whose product uses Claude. The link opens the Verification Portal, where companies apply to Anthropic's programs.

**The vendor's link no longer works.** Such links last about an hour, so one received yesterday is too old. Request a new one from the vendor at the time you intend to apply.

**You submitted, and a message said the organization isn't eligible yet.** A sent application shows **In review** on its page. When the eligibility message appears in its place, the portal never sent the application, and there is no decision to wait for.

**The page says In review and nothing has arrived.** Review can take several weeks. Check the application's page, which tells you when to expect a decision and lists anything you need to answer or retry. The decision itself comes from Anthropic by email. If EFS is the goal, spend the wait preparing for the program requirements, since meeting them can take time.

**The decision page shows Not eligible yet.** Either Anthropic didn't approve the application or an approval has ended. Look for a date or time when you can reapply. If the page gives one, wait until then and click **Apply again**. If it gives none, click **Contact support**.

**The page shows Setup isn't open for this organization yet.** The company is approved, but this particular organization can't accept the terms. Click **Contact support**. An organization that is ready to continue sees **Approved** with **Finish setup**.